Figures are in USD millions, Revenue and EBITDA are shown on a last-twelve-months (LTM) basis, and Growth is measured year over year (YoY) in this comparable company layout. The header also identifies the sector, lists the companies compared, and records the date in the line `As of [Date] | All figures in USD Millions`. The layout is the output format reference for the `/comps` slash command, which Anthropic publishes in its GitHub repository anthropics/financial-services.